# Which version added it? Questions about the TypeScript Claude Agent SDK

**When did `setModel()` stop rejecting unfamiliar model ids outright?**
In 0.3.268. From that release, an id that the CLI doesn't know locally is checked with the API on its first use in a session.

**Which release tells my permission dialog how to present itself?**
Version 0.3.268 added two optional hints to the options of `canUseTool`, the host's permission callback. `suppressAlwaysAllowRule` asks the dialog to leave out any persistent "always allow" choice, and `defaultToNo` asks it to start on the decline option.

**Where do `getSseLastSequenceNum(query)` and `getCcrEvent(query, message)` live?**
They belong to the browser SDK's SSE (server-sent events) transport and arrived in 0.3.267, together with the options `onDeliveryUpdate`, `onCatchUpTruncated` and `fromSequenceNum`.

**Can I limit how long the first turn waits for MCP servers?**
Yes, from 0.3.274. Pass `CLAUDE_CODE_MCP_STARTUP_WAIT_MS` via `env` to bound the wait, or set it to `0` to disable it. In that release the first turn kept awaiting `options.mcpServers` servers, but no longer spent up to 2 seconds on settings-file or plugin servers whose tools tool search defers. Version 0.3.284 kept a wait of up to 2 seconds, even at `0`, for servers named in `allowedTools` or by an `mcp_tool` hook.

**How does a stream-json host learn why startup failed, or how long it took?**
Both answers date from 0.3.274. On a known startup failure, the error result written before exit includes `startup_failure_reason`. With `CLAUDE_CODE_EMIT_STARTUP_TIMING=1`, the first `system/init` includes the per-phase `startup_timing` data that cloud sessions were already emitting.